Gradle integration and the dependency conflicts that come with it, building a custom UI versus using the default one, and getting access to audio, video or raw data are three recurring topics for the Zoom Meeting SDK on Android. These are the three common forum questions named in "Meeting SDK (Android) Pointers", the `android.md` reference file that ships with the Zoom plugin in Anthropic's knowledge-work-plugins repository on GitHub.